An agentic turn, also called an agentic loop, is the unit that a task budget covers in the Claude API's beta task budgets feature. It consists of everything Claude does in response to one user message that carries no tool results. A turn is not the same as an API request: a single turn can span several requests, and one budget applies across them.